A garden-design app maps each agent's name to an avatar: soil helper, layout helper, plant picker. After the team lets the lead agent consult for advice, the lookup starts failing on a name that nobody put in the table.

The missing entry is `anthropic.advisor`. Claude Managed Agents (beta) reserves that name for advisor consultations, which emit the same thread events as any other session thread. It turns up in two fields. On lifecycle events such as `session.thread_created`, it is the value of `agent_name`. On the delivery of the advice, it is the value of `from_agent_name`.

No separate event handler is required, so the fix is one new avatar keyed to `anthropic.advisor`. The app should also expect `session.thread_status_terminated` for that thread, because an advisor thread terminates when its consultation ends.